**Classifying denied, interrupted and cancelled tool calls**

Telling a denied tool call from an interrupted or a cancelled one by matching the wording of its result ties an application to that wording. The Claude Agent SDK for TypeScript offered a structured route in release 0.3.216. User messages gained the fields `non_execution_kind` and `user_feedback` for this classification, and both are found in a sidecar named `tool_result_meta`.